Which model should a grant-writing helper pick? It calls the Messages API on Amazon Bedrock, not through `bedrock-runtime`, and its builder wants Claude to labor over the budget narrative and then relax for tidying sentences later in the conversation.

Per-message effort does this by adding a `system` message with empty `content` and a new `output_config.effort`, which leaves the cached prefix intact. On this Amazon Bedrock listing the beta covers just three models: Claude Fable 5.1, Claude Mythos 5.1 and Claude Opus 5.5. The builder should choose among them and send the beta value `mid-conversation-output-config-2026-07-01`.

Picking Claude Opus 5 would fail, because on Amazon Bedrock it returns `Extra inputs are not permitted`, as do models that lack the feature altogether. Amazon Bedrock (`bedrock-runtime`) has a separate list of six models, so support there does not carry over.